**Troubleshooting network filtering in a Python browser toolset driver**

These entries cover a Playwright driver for the beta browser toolset in Anthropic's Python SDK. `is_allowed(url)` is the function behind your URL policy; in the example policy it returns true only for `about:blank` and for `http` or `https` URLs on listed hosts.

**Images and scripts load from unlisted hosts.** The URL policy checks `navigate` alone. Check whether the driver registers a request hook, the function Playwright runs before each request:

```python
class MyBrowser(BetaAbstractBrowserToolset20260801):
    ...

    # Register on the browser context: context.route("**/*", self._guard)
    def _guard(self, route):
        if not is_allowed(route.request.url):
            return route.abort("blockedbyclient")
        route.continue_()
```

**A WebSocket check refuses a listed host.** `_guard` doesn't see handshakes, so this check lives in a separate hook that does. The refusal comes from the scheme: the example policy turns away `ws://` and `wss://`. Convert the URL first:

```python
def websocket_allowed(url: str) -> bool:
    if url.startswith("ws://"):
        url = "http://" + url[len("ws://"):]
    elif url.startswith("wss://"):
        url = "https://" + url[len("wss://"):]
    return is_allowed(url)
```

**A redirect lands on a refused host.** Redirect hops bypass `_guard`. Use a hook that observes them, and block such hosts with egress rules on the container's network.

**A page reaches a local service despite a firewall.** Find out where the rules are enforced. Cloud firewalls and Kubernetes NetworkPolicy objects act outside the browser's container, and loopback within it is invisible to them. Under those rules alone, any loopback listener is reachable from a page. That includes a DevTools port, which exposes the list of open tabs and each tab's control address.